**Call order in the browser and computer toolsets**

The browser and computer toolsets, beta classes in Anthropic's Python and TypeScript SDKs, execute their calls sequentially. Each toolset follows the order in which Claude wrote the calls and runs one at a time. When a call fails, that toolset's later calls in the same turn are stopped. Enabling early start with `run_tools_eagerly` (TypeScript: `runToolsEagerly`), which lets calls begin while the response streams, alters neither rule.